**Computer use or browser use for a web-only task?**

*My workflow is entirely on websites: open a page, read a table, fill in a form. I figured computer use was the way to have Claude operate a browser. Am I right?*

There is a closer fit. When a task stays inside the browser, choose Claude's browser use tool over the computer use tool. The browser use tool lets Claude navigate, read, and interact with webpages in a browser environment that you provide.

The computer use tool is aimed at the desktop: it gives Claude screenshots plus mouse and keyboard control of a desktop environment. Opening pages, reading a table, and filling in a form all happen inside webpages, so the browser use tool matches your workflow better.